A university IT technician named Owen is preparing Linux lab servers where only root installs software. Researchers will connect from Claude Desktop over SSH, and Owen was about to grab whichever Claude Code version he found first.

The versions follow from the app on the researchers' devices. Preinstalling for Claude Desktop SSH remote sessions takes two programs, the remote server and Claude Code, and both version numbers are in the Claude Desktop release notes. Owen finds the release that the devices will run and notes two values: `Bundled Claude Code version` for Claude Code, and `SSH helper version`, which is the remote server's version.

Matching matters once the `sshHostProgramsPreinstalled` key is on, because Claude Desktop refuses Linux hosts that have no version it accepts. Claude Desktop 19.39161.1 or later also accepts older copies; earlier versions need exactly one version of each program.